Policy conflicts that used to surface in a review weeks after a design was finished can be caught during drafting, if the organization's policies are written as skills that constrain Claude's spec. Three items then go into version control as a record: the spec itself, the prompt behind it, and the skill versions that were in force. Sign-off belongs to the product owner, who also sends each flagged concern to its named policy owner. Anthropic sets out this governance arrangement for Stage 2, Design, of "The AI-native SDLC playbook," its guide to the software development lifecycle.